**I'm writing my own parser for `/v1/organizations/rate_limits` instead of using an SDK. What does the JSON look like?**

The organization endpoint of Claude's Rate Limits API, part of the Admin API, returns an object with a `data` array and a `next_page` field. Here is a sample trimmed to one entry, with `next_page` set to `null`:

```json
{
  "data": [
    {
      "id": "rlt_01EyY8kq14eviKJPgepbgBH4",
      "type": "rate_limit",
      "group": { "type": "batch", "id": "rlg_01Wn3pBz6kCg9vHtQ7mLxD5a" },
      "models": null,
      "limits": [{ "type": "enqueued_batch_requests", "value": 500000 }]
    }
  ],
  "next_page": null
}
```

Each entry carries its own `id` (sample values begin with `rlt_`), the type `"rate_limit"`, a `group` object identifying the rate limit group, a `models` field, and `limits`, an array of `{type, value}` pairs. `models` holds model IDs and aliases for `model_group` entries and is `null` for other group types.